**The permission was set, but in the wrong place**

Chloe looks after Windows workstations at an architecture firm on a Team plan. To let Claude Code use skills from the MCP servers her developers add, she wrote `disableDirectMcpSkills` with the value `false` into the HKCU registry. The skills stayed off.

Claude Code ignores a `false` for this key in the Windows HKCU registry. In addition, an organization that uses several managed sources has to set `false` in the highest-ranked one. Chloe identifies that source and places the value there:

```json
{
  "disableDirectMcpSkills": false
}
```

She also checks the remaining policies, because a `true` in any admin source keeps the skills off. The key covers every server except claude.ai connectors, and the skills need Claude Code v2.1.331 or later. Anthropic doesn't scan them, so `false` suits only servers she trusts.